When connectors you submitted for review read **Test link only** or **Not approved** again soon after you edited your OAuth app, check whether the edit started a review of the app. A change that does so cancels the connector review request that was open and returns its connectors to one of those statuses. This is how review requests work in sign-up from your connector, where Claude displays a **Continue with Claude** dialog box to people who add a connector. Signing in with Claude is prerelease software, so the behavior can change during the beta.